Diego, a freelance front-end developer, wants Claude to test a form on his local site, but Claude Code can't find the browser add-on he remembers installing last month.

The add-on is the Claude in Chrome extension, which gives Claude Code its browser automation. When Claude Code fails to detect it, Diego goes through five checks in order:

1. Open `chrome://extensions` and confirm that the extension is installed and enabled.
2. Run `claude --version` to verify that Claude Code is up to date.
3. Make sure Chrome itself is running.
4. Run `/chrome` in Claude Code and select "Reconnect extension" to re-establish the connection.
5. Restart both Claude Code and Chrome if the problem persists.

The extension has to be version 1.0.36 or later, and Chrome integration isn't supported with API key authentication, third-party providers such as Amazon Bedrock, or WSL.